To display an agent's reply progressively from Python, a Claude Managed Agents client asks for live previews at the moment it opens the session stream. The request needs the session's ID and a list naming the event type to preview, which for text is `agent.message`. In the Python SDK that list goes in the `event_deltas` argument of the beta `sessions.events.stream` method:

```python
stream = client.beta.sessions.events.stream(session_id=session.id, event_deltas=["agent.message"])
```